Notability is a digital note-taking app made by a North American software startup. Millions of students and professionals use it to capture ideas in three ways: handwriting, typing and audio recording. The app includes an AI study layer called Notability Learn, which uses Anthropic's Claude to convert the notes a student has already taken into flashcards, quizzes and summaries.